During an office move, a workplace technology manager has to register new Cisco and Polycom meeting rooms with Zoom, adjust a few existing ones and retire the rest. The Cisco/Polycom Rooms tag of the Zoom Conference Room Connector (CRC) API has five operations on managed rooms for this, listed in the Zoom plugin's reference in Anthropic's knowledge-work-plugins repository:

```
GET    /crc/managed_rooms              ListManagedRooms
POST   /crc/managed_rooms              CreateaManagedRoom
GET    /crc/managed_rooms/{deviceId}   GetaManagedRoom
PATCH  /crc/managed_rooms/{deviceId}   UpdateaManagedRoom
DELETE /crc/managed_rooms/{deviceId}   Deleteamanagedroom
```

A GET on `/crc/managed_rooms` lists the managed rooms, and a POST to the same path creates one. An individual room is addressed by its device ID, so she uses `/crc/managed_rooms/{deviceId}` with GET to retrieve it, PATCH to update it and DELETE to remove it.